**`claude_tag_user_ids[]` in the Claude Enterprise cost report**

`claude_tag_user_ids[]` narrows `GET /v1/organizations/analytics/cost_report`, the legacy Claude API cost report (Claude Enterprise plan, `read:analytics` scope), to Claude Tag usage attributed to specific Slack users. Claude Tag is Claude in Slack. The values are Slack user IDs such as `U0123ABCDEF`, not claude.ai user IDs. Usage outside Claude Tag never matches, and neither does Claude Tag usage that is not attributed to a single user. Per-user values come from `group_by[]=claude_tag_user_id`.

```
GET /v1/organizations/analytics/cost_report?starting_at=2026-03-01T00:00:00Z&claude_tag_user_ids[]=U0123ABCDEF
```